A retail chain's in-house litigator is handed a suit from a shopper who slipped on a wet floor, and she wants to chart what the shopper must show. For negligence, the claim-chart skill in Anthropic's claude-for-legal Litigation Counsel plugin supplies a baseline from Restatement (Second) of Torts §§ 281, 328A and CACI 400. The five elements are duty of care, breach of duty, actual cause (cause in fact), proximate cause (legal cause), and damages. Since she is defending, one caveat matters directly: whether the jurisdiction follows a contributory or a comparative negligence regime affects how the chart works as a defense. The template also notes that some jurisdictions require physical injury before emotional distress damages can be recovered. The local pattern jury instruction or statute controls over the baseline.